To manage devices, run automation suites and view test results on the Kobiton mobile testing platform from within Claude, a user can add a plugin from the Claude marketplace. That plugin reaches the platform through an included Kobiton connection, whose address is api.kobiton.com. In the marketplace it is listed under the name Testing.